Generic answers from an AI usually point to missing context: it has not been told about the work. Supplying that background helps, and making it carry over from one session to the next gives a scientist an assistant already familiar with their research, methods and goals. Lessons on doing this appear under "Give AI the context and goals it needs" in AI Fluency for Scientists, a beta course on Claude Academy.